# Design note: removing prefills from a Claude Opus 4.5 application

**Background.** A support-ticket tool calls the Claude Messages API with Claude Opus 4.5. Three of its requests end `messages` with an `assistant` message that the team wrote, which Claude then continues. This technique is called a prefill, and it sets how a response begins. The tool uses it to open JSON output, to start a summary in a fixed layout, and to skip a preamble.

**Why it must change.** Claude Opus 4.5 is deprecated on Anthropic-operated platforms, where Claude Sonnet 4.5 is already retired. Partner-operated platforms keep their own retirement schedules. The recommended replacements for both models reject a prefill, so the migration involves more than a new model name.

**Scope.** Only a final `assistant` message counts as a prefill. The team's hand-written `assistant` messages earlier in a conversation are not prefills and can stay. Each affected request will now end with a `user` message.

**Replacements.**

- *Ticket classification as JSON.* Structured outputs make the response follow a schema. The category field gets an `enum`, which restricts it to fixed options. Capitalization is the exception on Claude 5.5 and earlier models.
- *Summary layout.* The format is described in the system prompt, which is the request's `system` field.
- *Preamble removal.* The system prompt asks for a direct answer.

**New work.** The prefill determined the opening of each response, whereas an instruction in the system prompt doesn't guarantee how the response starts. The summary and direct-answer paths therefore gain a step that inspects the response text in code before the tool uses it.